**Worked example: two jobs and a Claude orchestrator**

An orchestrator is a design where a frontier Claude model makes a plan and delegates bulk work to cheaper worker models. Along with the advisor (a cheap executor that consults a frontier model on hard decisions), it is one of only two measured arrangements where a pair of models can beat a single model. Consider two jobs.

**Job A: summarize a document collection larger than any context window.** The documents are independent, and there are too many for one context, which is the condition under which delegation buys something. Anthropic's measurement on work exceeding any context window found the orchestrator costing about half as much as the frontier model alone, with a lower score. The team builds it as a candidate and lets the eval judge whether the score drop is acceptable.

**Job B: debug a failure where each step depends on the last.** This is one dependent chain, and it fits in a single context. An orchestrator would pay for a plan, a handoff and a merge, all of which a lone model gets for free. In every such case measured, the coordinator's model running alone at lower effort came out ahead, so the team sweeps effort on one model.

Search work sits between these. On routine search, the orchestrator served as tail insurance: about half the average cost, and less still at the expensive tail. The result reversed on the harder full set. Tail cost deserves that attention because a few tasks can dominate spend, as in the 20-problem research run where two problems carried 43% of it.